Where does a web app inside the Zoom client actually run, and how does it reach the meeting? According to the `zoom-apps-sdk` skill of the partner-built Zoom plugin in Anthropic's knowledge-work-plugins repository, the answer to the first question is Zoom's embedded browser. The answer to the second is the set of capabilities offered by `@zoom/appssdk`. An app built this way with the Zoom Apps SDK is a Zoom App.